**A note to a teammate taking over the eval loop**

You are inheriting our hill-climb on the Claude-powered code-review bot: each round we change something, rerun the fixed eval and compare scores. When the next change isn't obvious, a fresh analyzer subagent, spawned with the Claude Code Task tool, proposes it. Here is what I wish I had known on day one.

Tell the analyzer what winning means this round. Name the target metric and say whether higher or lower is better. List the guardrail metrics, meaning the ones that must not regress. Add the off-limits list and the approximate noise floor on the target metric, below which a result is mostly chance.

Give it the right material: the current version of the artifact (for us, the system prompt), the train-split rows of `results.jsonl` with each case's full `grade` dict, and the matching transcripts. From those it finds the worst cases on the target metric, sets a couple of the best beside them for contrast, and names the single behavior that most often costs the metric.

Guard the held-out test split. If you open `trajectory/scores.tsv` to choose cases to focus on, cut it down to train rows first. Any test-row movement that feeds a proposal leaks the held-out signal, and the analyzer is told not to reference test cases at all.

Finally, don't reject a proposal just because it leaves the prompt alone. Especially in early rounds, it is fine for the analyzer to try a different lever, such as a tool description or an API parameter. Finding out where the headroom is can be worth a round, and it is an alternative to one more wording of the same sentence.